**How the Anthropic SDK produces OpenTelemetry spans**

With OpenTelemetry, the Anthropic SDK can emit a span for each request it sends to Claude. The object responsible for creating those spans is the *tracer provider*, an OpenTelemetry component that builds spans and hands them to an exporter. The SDK picks up whichever tracer provider your application has registered, and for that reason the calls you already make, such as `client.messages.create()`, need no changes.

Order matters. The provider has to be registered before the first SDK call you want traced.

A console exporter lets you see output before any observability platform is connected. This Python program registers a provider that prints every span and then sends one message to `claude-opus-5-6`:

```python
from anthropic import Anthropic
from opentelemetry import trace
from opentelemetry.sdk.trace import TracerProvider
from opentelemetry.sdk.trace.export import ConsoleSpanExporter, SimpleSpanProcessor

provider = TracerProvider()
provider.add_span_processor(SimpleSpanProcessor(ConsoleSpanExporter()))
trace.set_tracer_provider(provider)

client = Anthropic()

message = client.messages.create(
    model="claude-opus-5-6",
    max_tokens=1024,
    messages=[{"role": "user", "content": "Hello, Claude"}],
)
print(message.content)
```

Running it prints a single span named `anthropic.messages.create`. Nothing related to tracing is passed to `Anthropic()`, because the `trace.set_tracer_provider(provider)` line above it is what connects the two.

Once the console output looks right, moving to a real backend is a change of exporter. Swap `ConsoleSpanExporter` for an OTLP exporter pointed at your observability platform. The OpenTelemetry project documents exporter setup for each SDK language: Python, TypeScript, .NET, Go, Java, PHP, Ruby and Rust.